An operations director juggles one tool for filling in outside websites, another for the shared inbox and a third for updating customer records, and she asks whether a single foundation could cover all three. Freedom Forever, the residential solar installer, runs these jobs on one. Claude Agent SDK is its primary agent framework for production workflows. The system submits permits on third-party utility and municipality websites and processes incoming permit emails in real time. It also connects to Freedom Forever's custom CRM, its customer-management system, for scheduling, task completion, file analysis and handoffs to people. According to Anthropic's case study, this single, unified framework powers automation across the business, linking web automation, CRM workflows, file validation and sales support.